**Q: Someone told me Qonto customers have handed six-figure transfers to its AI agents. Did that really happen?**

It did, according to Qonto. The company reported in Anthropic's case study that customers delegated transfers as large as €100,000 to its AI agents, with the final approval always the customer's by design. Qonto also reported that one customer's 500-plus monthly invoices were generated in a single batch. A pattern that surfaced across users was that they never had to learn the platform first. Allison Pianpanya, Staff Product Marketing Manager for Qonto's AI Lab, said the onboarding barrier "is disappearing entirely."